An administrator reviewing what automation did to the plugins of a Claude Enterprise organization, such as uploads, deletions or served-version changes sent through the Plugins API, needs a record tied to each key. Querying the organization's Compliance API Activity Feed provides it. The responsible key is identified by its `apikey_` ID, and the actor type is `api_actor`. Expect gaps for no-op requests, since a write that altered neither a field nor a setting is never recorded.